**One thread of a run seems stuck**

Knowing the ID of a misbehaving thread doesn't let a Claude Managed Agents client (beta) stop it when the thread belongs to a workflow run, the execution of a program the agent wrote. Archiving that thread is refused too for as long as the run stays open. At the level of the whole run, no event from the client ends it, `user.interrupt` included. The client can send a `user.message` asking the agent to stop its runs, and a run can also be ended by archiving the session.